The team behind a spreadsheet add-on is registering its subscribers with Anthropic so that each subscriber's Claude requests can be told apart. During code review, someone spots that the registration call never says what kind of customer this is and asks whether the request is incomplete.

The call creates a Claude Platform user profile, which represents one end customer, through `POST /v1/user_profiles`. The field that sets the profile's type is `access_type`, and like every other field it is optional. A request without `access_type` makes an `application` user profile, the type for end customers who use the developer's product. Even this body does so:

```json
{}
```

Subscribers who use the add-on are end customers using the team's product, so the default type matches them. The request returns the profile with its `uprof_` ID, which the add-on sends on every request for that subscriber.